**Q: How do I test my MCP widget in Claude while the server is still on my laptop?**

Add the server as a custom connector in claude.ai, and use a Cloudflare tunnel to reach it during local development. That is the approach recommended by the `build-mcp-app` skill in Anthropic's `mcp-server-dev` plugin for testing an MCP app, an MCP server that also serves interactive UI widgets.

The reason the skill gives is that this route exercises the real iframe sandbox in which Claude renders the widget, along with the real `hostContext`, the information the host passes to the widget. The skill points to https://claude.com/docs/connectors/building/testing for details on testing.